**Q: After I finish working in Claude Code, I'd like a script to ask that same conversation for a recap of the changes and grab the text. Can a script talk to an existing session?**

Yes. Pass the session's ID to `claude -p --resume`, which sends a follow-up prompt to the existing session, and request JSON so the response is structured:

```bash
claude -p --resume <session-id> --output-format json "summarize what we changed" | jq -r '.result'
```

Here `jq` reads the `result` field, which holds the answer.

One exception applies. If the ID belongs to a background session that is still running, piped output or a flag like `--output-format json` means Claude Code sends nothing, prints how to open or stop that session, and exits with status 1.